**Why a removed Claude Tag channel can come back**

A Slack channel that was disabled and then removed from Claude Tag can reappear under a new identifier the next time Claude is used in it. The reason is that the channel's own `enabled: false` is one of the settings deleted on removal, which returns the channel to inheriting. An administrator who wants Claude kept out of a channel therefore cannot rely on the beta Claude Tag API's Remove Slack Channel call for that:

```
DELETE /v1/organizations/claude_tag/slack_channels/{id}
```